`Ctrl+X B` changes what Claude Code's diff panel compares against. Each press cycles to the next of three comparisons: this session's changes, your uncommitted changes as one list, and everything since your branch split from the default branch. Claude Code remembers the choice for each repository, and you can rebind the key. The shortcut works while the panel is open, which `/diff` does in fullscreen rendering on v2.1.287 or later.